A game studio keeps its level-testing instructions in its repository and counts on the agent finding them there without extra setup. The studio is now weighing whether to run the agent's tools on its own render machines.

The behavior it depends on in Claude Managed Agents (beta) is repository skill discovery, which is a cloud environment feature. A cloud environment is the default option, where Anthropic runs a fresh Linux container for each session. A self-hosted sandbox, where the studio's own worker program carries out bash and file tool calls, gives up repository skill discovery.

Skills as such are listed among the things that carry over in a switch, so the loss is specifically discovery from a repository. If the testing workflow relies on that discovery, the studio should keep its sessions in a cloud environment.